**Whose identity does a WIF admin request run under?**

*Am I the actor, or is it some service account? I'm trying to understand the Claude Admin API before I automate anything.*

It depends on how the `org:admin` token was obtained, and the Workload Identity Federation (WIF) endpoints support two ways.

With an interactive sign-in from your terminal, which needs the latest version of the `ant` CLI, the token comes from your own login and acts as a user. With the workload path, meant for CI and automation, a federation rule yields a federated token that acts as a service account.

Permissions differ between them. A federated service-account token cannot perform every WIF management operation, so check that the operations you tested by hand are permitted for it before moving them into a pipeline.